Precedent transactions analysis is one of three primary valuation methods, alongside discounted cash flow and trading comparables, in the valuation reference of the initiating-coverage skill in Anthropic's equity-research plugin (anthropics/financial-services repository). It values a company by the prices paid for similar companies in mergers and acquisitions (M&A). The reference says the result reflects control premiums, the amount by which an offer exceeds the target's unaffected stock price, as well as strategic value.